Greta is prototyping an agent that reviews a watchlist and proposes stock trades. She asks whether her first version can place those trades for real.

In Anthropic's launch-your-agent skill, a Claude Code skill for Claude Managed Agents, the `broker.place_order` template is marked mock or paper only, and real execution is always a gated later version. Her first version can record orders in this shape:

```jsonc
{"type":"object","required":["ticker","side","quantity","order_type"],"properties":{
  "ticker":{"type":"string"},
  "side":{"type":"string","enum":["buy","sell"]},
  "quantity":{"type":"number"},
  "order_type":{"type":"string","enum":["market","limit"]},
  "limit_price":{"type":"number"},
  "time_in_force":{"type":"string","enum":["day","gtc"],"default":"day"}}}
```

Every mocked order needs a `ticker`, a `side` of buy or sell, a `quantity` and an `order_type` of market or limit. The `limit_price` field is optional, as is `time_in_force`, which accepts `day` or `gtc` and defaults to `day`.